The owner of a job shop has never linked any of his software to an assistant. What he has is a shared folder where scheduled spreadsheets from each system land. He assumes that a proper combined view of the plant's data must wait for an integration project.

It doesn't have to, under the data-consolidate skill in the Claude for Manufacturing plugin. When no connector (a live link to a system such as the ERP) is available at all, the skill runs on the export folder alone, and it treats that run as a complete outcome. Its stated reason for existing is that most real manufacturing data arrives as a file rather than through a connector.

The owner can say "consolidate the exports" and receive the XLSX dataset and the HTML data quality report. The skill tells Claude to state which sources were file-sourced.